The Snowflake Cortex Code plugin for Claude Code provides two kinds of components, as described in its claude.com marketplace listing. Its slash commands cover code review and task delegation. Its skills cover three areas: routing, run, and setup. These come with a plugin whose main job is to send Snowflake prompts automatically from Claude Code to Cortex Code for execution.